**The side panel vanishes when you click another message**

A consultant asks Claude to sort her unread mail, then clicks a client's message to read while she waits. The side panel goes blank and the work ends halfway.

She is using Claude for Outlook, the add-in that brings Claude into the Outlook inbox and calendar, and her Claude pane was not pinned. When the pane is unpinned, Outlook can close or reload it as soon as another email is selected, and Claude stops.

The fix is to select the pin icon at the top of the Claude pane before sending a request. A pinned pane stays open as she moves between emails, so Claude can keep working. The order matters, because pinning while Claude is working can itself stop Claude. Microsoft does not offer pinning in Outlook.com or for appointments and meetings.